**I've blocked reads on a big data directory in my TypeScript Agent SDK sandbox, but one subfolder in there has fixtures my tests need. Do I have to split up the deny list, or is there a way to carve out an exception?**

There is a property for exactly this. `allowRead` in `SandboxFilesystemConfig` lists file path patterns to re-open for reading inside a path covered by `denyRead`, the list of patterns denied read access. It defaults to `[]`.

```typescript
sandbox: {
  enabled: true,
  filesystem: {
    denyRead: ["/srv/data"],
    allowRead: ["/srv/data/fixtures"]
  }
}
```

Keep the two together: if you set `denyRead` in the `sandbox` option, set `allowRead` in that same option.